**Seeing what the primary agent and its subagents say to each other**

To log the exchanges between the primary agent and its subagents in Claude Managed Agents (beta), watch the primary thread at `/v1/sessions/{session_id}/events/stream`. Outgoing tasks and follow-ups identify their recipient through `to_session_thread_id` and `to_agent_name`, with the message in `content`; these are `agent.thread_message_sent` events. Reports and questions coming back identify their sender through `from_session_thread_id` and `from_agent_name`, again alongside `content`; those are `agent.thread_message_received` events.